**Isn't the history-editing check opt-in?**

*I understood that Claude only rejects edited conversations if you set `prefix_mismatch_behavior` to `"error"`. We never set it, and Claude Fable 5.2 still returned a 400.*

It isn't opt-in on that model. The preserved-thinking check, which rejects a thinking block when the system prompt, tool list or an earlier message has changed since the block was produced, applies to every account on Claude Fable 5.2, Claude Mythos 5.2, Claude Opus 5.6 and Claude Sonnet 5.6. It also applies to every account on Claude Mythos 5.1 when that model is used on the Claude API, Vertex or Foundry.

Even on Claude Fable 5.1 and Claude Opus 5.5, where `"error"` always triggers the 400, leaving the setting unset may still produce it.